**Q: First time trying the Claude Code Migration Kit. How do I get it set up next to my project?**

Clone the kit inside the repo you are migrating, or adjacent to it:

```
git clone <kit> ./migration-kit
```

Next, copy or `@`-import the kit's `CLAUDE.md` into the target repo's `CLAUDE.md`. Do this before the kit's six migration steps begin, because that file is the operating manual every session reads.

Installing the kit's skill is optional. If you want it, run:

```
cp -r migration-kit/skill ~/.claude/skills/code-migration
```

After copying, open the installed SKILL.md and replace the `[kit path]` placeholder inside it.